**`usage.list` filtered by workspace and API key (Python SDK)**

`client.beta.organization.analytics.usage.list` calls the usage endpoint of Claude Platform's beta Usage and Cost Analytics API. For a Claude Console organization, this call narrows one week to a single workspace and API key, and returns one row per service tier covering the whole week. The List Workspaces and List API Keys endpoints, or the Claude Console, supply the IDs.

```python
import anthropic

client = anthropic.Anthropic()

rows = client.beta.organization.analytics.usage.list(
    starting_at="2026-09-01T00:00:00Z",
    ending_at="2026-09-08T00:00:00Z",
    workspace_ids=["wrkspc_01JwQvzr7rXLA5AGx3HKfFUJ"],
    api_key_ids=["apikey_01Rj2N8SVvo6BePZj99NhmiT"],
    group_by=["service_tier"],
)

for row in rows:
    print(f"{row.group.service_tier}: {row.usage.total_tokens}")
```